**Grouping setup events by version of the proposed administrators**

Several events in a parent organization's Centralized Management setup can relate to one version of its proposed administrators. To group them, compare the timestamp that says when the proposed administrators had last changed at the point each event was recorded: matching timestamps mean the same version. In the Claude Compliance API, that optional date-time value is `set_changed_at` on `parent_organization_centralized_management_setup_updated` activities, which `GET /v1/compliance/activities` returns.